# Design note: what contains a secret in the Agent Proxy's secrets file

The self-hosted Agent Proxy can hold credential values on its own side, listed by id in a secrets file, while claude.ai stores only references to those ids. This note covers who can cause a secret to be sent, and where it can end up.

**Entries aren't tied to one credential.** A person who can edit credentials in the organization's settings can make any reference name any entry. The file carries no label for the kind of secret inside, so an entry's value could be placed in a bearer header and delivered to every host in that entry's `allowed_hosts`. The admission rule follows from this: the file holds only secrets that every credential editor could be trusted with.

**The host list is the boundary.** Each entry gets the narrowest `allowed_hosts` that does the job, because a host name may be shared with strangers. Other AWS customers run API Gateway and S3 website hosts that an all-of-AWS wildcard would match. Exact names aren't automatically private either, as `storage.googleapis.com` serves buckets that anyone can own.

**Anthropic's hosts stay off the list.** Listing them lets the secret reach Anthropic. A Google Cloud ID token created by the proxy could reach Anthropic the same way.

**Transport is enforced, ports are not.** When a request would carry a saved credential over plain HTTP, the proxy answers HTTP 403 and the host receives nothing. An allowed host can still be contacted on any port as far as `allowed_hosts` is concerned.

**Storage copies get an extra, partial control.** Enabling the `storage` type of block adds a block on S3 and Cloud Storage copies made with an AWS or Google Cloud key. It is best-effort.